After inheriting a ten-year-old web application, a tech lead notices that different teams pulled in different packages for making web requests and for reading JSON. He asks whether cleaning this up matters for security or is only tidiness.

According to Anthropic's "Preparing your security program for AI-accelerated offense," it matters. Most large codebases accumulate multiple libraries doing the same job, such as several HTTP clients or several JSON parsers. Anthropic says this gives attackers more opportunity and brings no functional gain to the team.

The suggested check is small. He points a large language model (LLM) at the project's lockfile and asks which dependencies overlap, and what migration and consolidation would look like. Anthropic describes this as a one-hour exercise that often pays off.